The reminder in a ski resort's ops calendar says "swap signing certificate" two weeks before it lapses. The developer behind the lift-maintenance tools picked that margin from habit, and for this install it comes too late.

Those tools reach Claude Enterprise through an MCP tunnel, and the resort supplied its own certificate authority (CA) and key at deployment (`caSecret` on Helm, `--ca-dir` on Docker Compose). The tunnel's setup component uses that CA to issue the proxy's server certificate. Each certificate that setup issues lasts 90 days, and setup refuses a CA that expires sooner than that. With two weeks left, the old CA could no longer be used to issue anything.

The reminder has to move so that the replacement finishes more than 90 days before the CA's expiry date. The tunnel stack doesn't renew the CA, and requests fail once it expires.